**`PreCompactHookInput` (Claude Agent SDK, Python)**

`PreCompactHookInput` defines the data handed to a hook callback for `PreCompact` events in the `claude-agent-sdk` Python package. On top of the shared `BaseHookInput` fields it carries three keys. `hook_event_name` is always `"PreCompact"`. `trigger` reports what triggered the compaction and takes one of two values, `"manual"` or `"auto"`. `custom_instructions` holds custom instructions for compaction as a string, or `None`.

```python
class PreCompactHookInput(BaseHookInput):
    hook_event_name: Literal["PreCompact"]
    trigger: Literal["manual", "auto"]
    custom_instructions: str | None
```